**My first call to Claude Platform on AWS: how does it know where my request belongs? Is that implied by my AWS credentials?**

You state it explicitly. On Claude Platform on AWS, the Anthropic-operated Claude platform that you reach through your AWS account, inference requests and resource requests are aimed at a workspace. You name that workspace by putting its ID in the `anthropic-workspace-id` header of the API call.

The ID has a tagged format: the prefix `wrkspc_` and then an alphanumeric identifier. A header with a sample ID looks like this:

```text
anthropic-workspace-id: wrkspc_01AbCdEf23GhIj
```

Replace the sample value with the ID of your own workspace. If the value you were about to send doesn't begin with `wrkspc_`, it isn't a workspace ID.